# Design note: what deletes sessions after Claude Desktop v4.16336.0

Four changes in the release of 2026-11-03 affect when conversations and Cowork tasks are deleted. The first three concern third-party (3P) deployments, where an administrator sets retention periods, the number of days before idle sessions are deleted.

**Cowork tasks follow their own period.** A breaking change made an unset `desktopHome` read as `standard` at launches after 12:00 PM PT on November 10, 2026, even on devices with `chatSessionRetentionDays`. A new conversation that is a Cowork task falls under `coworkSessionRetentionDays`, and the chat period does not delete it. A configuration needs both keys.

**The hold ends.** `sessionRetentionHold` (Suspend session deletion) was deprecated, to be ignored from 12:00 PM PT on December 17, 2026. The idle sessions that it protected are then permanently deleted by the retention periods. To preserve them, raise all three periods to 3650 days where they are set and in every per-group policy that sets one, wait until devices have those values, and then remove the key.

**Stale profiles stop shielding a device.** A setting left past its deprecation date, such as `organizationPluginsUrl`, became ignored where it had been an error. A device profile that holds only such settings no longer locks local settings or sets aside the Admin Console's configuration. The Admin Console's retention periods then delete idle sessions for good.

**A reset can reach the server.** Outside the 3P-only changes, Reset App Data began deleting the signed-in account's Cowork tasks from Anthropic servers before resetting, in cases where its confirmation dialog says so. The related command Help > Troubleshooting > Delete Cowork VM Sessions and Restart was renamed Delete Cowork Data and Restart.